**Bash tool, Go SDK, Messages request. Syntax?**

In the Anthropic Go SDK, `Tools` on `MessageNewParams` is a slice of `anthropic.ToolUnionParam`, a union struct whose variant fields begin with `Of`. For the bash tool, set the `OfBashTool20250124` variant to a pointer to `anthropic.ToolBash20250124Param`, with `Type` as `"bash_20250124"` and `Name` as `"bash"`:

```go
params := anthropic.MessageNewParams{
	Model:     anthropic.ModelClaudeOpus5_6,
	MaxTokens: 1024,
	Messages: []anthropic.MessageParam{
		anthropic.NewUserMessage(anthropic.NewTextBlock("hello")),
	},
	Tools: []anthropic.ToolUnionParam{{
		OfBashTool20250124: &anthropic.ToolBash20250124Param{
			Type: "bash_20250124",
			Name: "bash",
		},
	}},
}
```

The word order differs between the two names: the field reads `OfBashTool20250124` and the type reads `ToolBash20250124Param`. Only one variant field per union value can be non-zero.